**Q: We have a different AI platform in house. Presumably the S&P Global Plugin's skills need some converter or special tooling before they'd work there?**

No conversion is needed. The skills in the S&P Global Plugin are plain markdown files, and the README says they require no special formatting or tooling. Any AI platform that supports custom instructions, system prompts or knowledge file uploads can use them. The mechanism varies by platform, but the principle is to load the skill content so the model has it as persistent context. Where the platform has a system prompt or persistent instruction layer, paste the markdown there. Where it supports file-based knowledge retrieval, upload the skill file.